**Any way to work with the Claude API from a terminal? Ideally with resources kept in files.**

Use the `ant` CLI. It is a command-line client for the Claude API that Anthropic launched on April 8, 2026. It brings three things: faster interaction with the Claude API, native integration with Claude Code, and versioning of API resources in YAML files.

The YAML versioning is the piece that answers your second wish, since it lets your Claude API resources be versioned as files. If you already work in Claude Code, the `ant` CLI integrates with it natively.